**Q: I've built plenty of Node servers. What does the `build-mcp-app` scaffold actually do on the server to get the ext-apps library into the widget HTML?**

The scaffold in the `mcp-server-dev` plugin's `build-mcp-app` skill reads the ext-apps browser bundle with `readFileSync`, rewrites its trailing `export{...}` statement into a `globalThis.ExtApps={...}` object, and substitutes the result for a placeholder in the widget's HTML:

```typescript
const require = createRequire(import.meta.url);
const bundle = readFileSync(
  require.resolve("@modelcontextprotocol/ext-apps/app-with-deps"), "utf8",
).replace(/export\{([^}]+)\};?\s*$/, (_, body) =>
  "globalThis.ExtApps={" +
  body.split(",").map((p) => {
    const [local, exported] = p.split(" as ").map((s) => s.trim());
    return `${exported ?? local}:${local}`;
  }).join(",") + "};",
);
const pickerHtml = readFileSync("./widgets/picker.html", "utf8")
  .replace("/*__EXT_APPS_BUNDLE__*/", () => bundle);
```

The scaffold calls this bundling mandatory, because the Content Security Policy (CSP) of the iframe that displays the widget blocks CDN script fetches.